The zero data retention (ZDR) terms and the Enterprise Frontier Safeguards (EFS) terms lead to different guides. A company that serves Claude to customers and has accepted the ZDR terms alone is not on the path for offering EFS to them, a beta offering that places customers' safety data in a bucket the company or the customer holds. Without the EFS terms accepted, that company follows the User profiles guide instead.